**Q: We push Claude Code policy through MDM. I suspect that none of it reaches Anthropic-hosted cloud sessions. True?**

True. Of the delivery methods, only server-managed settings reach Anthropic-hosted cloud sessions, according to Anthropic's enterprise guide to securing coding agents (November 23, 2026).

The guide lists three ways that managed settings, the settings admins control centrally, can reach a Claude Code session. The first is server-managed settings from the Claude admin console. The second is an MDM or OS-level policy, which is what you use. The third is a managed settings file. Policy intended for Anthropic-hosted cloud sessions therefore has to be delivered from the Claude admin console.